Claude in Chrome, the extension that lets Claude use a person's own Chrome browser in Claude Cowork, is controlled for a Team or Enterprise organization from Organization settings > Claude in Chrome (claude.ai/admin-settings/browser-extension). The organization setting is only part of the setup, because users' browsers still need the extension deployed or installed.